Each round of isolating the Claude Code mod behind `refused to the engine` has the same shape: turn off one mod, start a session that writes a fresh debug log, and search that log for the phrase. Finding it means the next mod should be turned off; not finding it means the most recently disabled mod refused the settings request and should stay off. Keep the session's original flags, and change the path each time you pass `--debug-file` in your shell, as in `claude --debug-file ./settings-read-2.log`.